**Tried setting the permission policy to the string "auto" on my Go Managed Agents toolset. Wrong shape, I guess?**

Yes. Anthropic's Go SDK models the policy as a union, `anthropic.BetaManagedAgentsAgentToolsetDefaultConfigParamsPermissionPolicyUnion`. You pick `auto` by setting its `OfAuto` variant to a pointer to an empty struct, and the union goes in the `PermissionPolicy` field of the toolset's `DefaultConfig`:

```go
DefaultConfig: anthropic.BetaManagedAgentsAgentToolsetDefaultConfigParams{
    PermissionPolicy: anthropic.BetaManagedAgentsAgentToolsetDefaultConfigParamsPermissionPolicyUnion{
        OfAuto: &anthropic.BetaManagedAgentsAutoPolicyParam{},
    },
},
```

This requires Go SDK 1.72.0 or later. With `auto` selected, a tool call can pause for approval, and your event-streaming loop has to answer it. Send `deny` when nobody is watching the run, and never approve every paused call.